The browser use tool (`browser_toolset_20260801`) supports eight models from Claude's Opus, Sonnet, and Haiku lines:

- Opus: `claude-opus-5-6`, `claude-opus-5-5`, `claude-opus-5`, and `claude-opus-4-8`
- Sonnet: `claude-sonnet-5-6`, `claude-sonnet-5-5`, and `claude-sonnet-5`
- Haiku: `claude-haiku-5-5`

With any of them, Claude can navigate, read, and interact with webpages in a browser that your application runs. Fable and Mythos models also appear among the supported models.